Reaching full zero trust takes a multi-year program, yet internal services can gain device-verified access gated by multi-factor authentication (MFA) without a fundamental redesign. Native options come from every major cloud provider, and organizations running on-premises or across multiple clouds have several commercial and open-source choices. The tool that does this is an identity-aware access proxy, which Anthropic offers as a practical tip in its guidance "Preparing your security program for AI-accelerated offense."